"Promotions climb a ladder; demotions don't" is a lifecycle rule in the ONCALL.md template of Anthropic's On-Call Kit. To suggest that a stale or closed incident is live again, Claude needs evidence newer than the verdict it would overturn. Its own earlier posts, or re-reading an unchanged status line, never count as activity, because otherwise its sweep would keep every zombie incident alive forever. Treating an incident as quieter may rest on older evidence. The template's reasoning is that a wrong "quieter" is cheap to fix, while a wrong resurrection is the failure mode the ladder exists to prevent.